A developer of a restaurant-finder app for iOS 27 keeps searching Anthropic's API reference for how sessions, transcripts and on-device tools behave in Swift, and the type names never turn up.

The names belong to Apple. With Claude for Foundation Models, the beta Swift package that serves Claude through Apple's Foundation Models framework, `LanguageModelSession`, `@Generable`, `Transcript` and `Tool` are framework surface. Apple's Foundation Models documentation at https://developer.apple.com/documentation/foundationmodels covers them. The Claude API reference covers the underlying Messages API that the package uses.

One line of the app shows the split:

```swift
let session = LanguageModelSession(model: model, tools: [FindRestaurantsTool()])
```

The session type and the `Tool` protocol that `FindRestaurantsTool` conforms to are Apple's, while `model` is the package's `ClaudeLanguageModel`. Questions about the standard Messages API requests that reach the app's own proxy go to the Claude API reference.